**Comparison: three Anthropic resources on nonprofit work beyond chat**

Anthropic's nonprofit resources on claude.com include one article and two webinars that each describe Claude doing more for a nonprofit than holding a conversation. They differ in format, subject and emphasis.

| Resource | Format | Subject |
|---|---|---|
| "Expanding Claude for Nonprofits" | Article, Oct 26, 2026 | The new Claude for Nonprofits plugin |
| "Claude for Nonprofits: Moving Your Workflow Beyond Chat" | On-demand webinar | Projects, Skills and Connectors |
| "Cowork for Nonprofits" | On-demand webinar | Claude Cowork |

The article is an announcement. In it, Anthropic presented the Claude for Nonprofits plugin as bringing new skills to every verified nonprofit organization. Anthropic said that the plugin takes on operational work that stretches small teams across fundraising, marketing and hiring.

A practical demonstration is the emphasis of the "Beyond Chat" webinar. This hands-on session treats Projects, Skills and Connectors as what follows chat, and it shows all three on real nonprofit workflows. It is tagged under Claude for Nonprofits and Claude apps.

Delegation is the theme of the Cowork webinar. Anthropic's description calls Cowork "Claude you can hand off work to, not just chat with," and explains that the user describes the need and directs Cowork to the source material.

Someone asking which areas of nonprofit work the plugin addresses would find fundraising, marketing and hiring named in the October 2026 article. For a demonstration of Projects, Skills and Connectors, the "Beyond Chat" session is the match, and "Cowork for Nonprofits" is the one about handing off work.